**Q: Our meetings often begin ten minutes behind schedule. How long does the sample Zoom RTMS bot wait for the stream to start, and can I change that?**

Five minutes by default, and you can change it. In the RTMS (Real-Time Media Streams) bot example from the Zoom plugin, a partner-built Claude plugin in anthropics/knowledge-work-plugins, the setting is `webhook_wait_timeout_ms`, with a default of 300000. It limits how long the bot waits for Zoom's `meeting.rtms_started` webhook. The example says to raise it when meetings may start late, which matches your case, and to lower it when you need fast failure detection. The `loadConfig` function reads it from an environment variable:

```javascript
webhook_wait_timeout_ms: 
    parseInt(process.env.RTMS_WEBHOOK_WAIT_TIMEOUT_MS) || 300000
```